Existing workspaces and Legacy ZDR (Zero Data Retention) is the procedure for using a Claude Platform workspace that already exists for Enterprise Frontier Safeguards (EFS). It replaces the steps for creating a new workspace. One caveat applies if the workspace carries traffic: some requests can stay uncovered by Access Transparency, which records when Anthropic personnel access covered data, for as long as those requests are kept.